**Cache results in "Migrating from the OpenAI Agents SDK"**

The Claude Cookbook notebook "Migrating from the OpenAI Agents SDK", published March 9, 2026, demonstrated automatic prompt caching in the Claude Agent SDK for Python. It sent the query "Coffee, $6" twice, each time in a new `ClaudeSDKClient` context with the same `ClaudeAgentOptions`.

| Run | `cache_creation_input_tokens` | `cache_read_input_tokens` | `input_tokens` |
|---|---|---|---|
| 1 | 38,728 | 66,272 | 4 |
| 2 | 659 | 95,025 | 4 |

Run 1 was not a cold start: earlier calls using those options had already warmed the cache, which explains its substantial read count.